**No more formatting passes by hand**

Camila reviews front-end pull requests and is tired of running Prettier herself on every file that Claude Code has just changed. She would like the formatter to run on each file right after it is edited.

A Claude Code hook does this. Hooks are shell commands that Claude Code runs at lifecycle events, so the formatting always happens whether or not the model thinks of it. Camila uses the `PostToolUse` event with the matcher `Edit|Write` in her settings file:

```json
{
  "hooks": {
    "PostToolUse": [
      {
        "matcher": "Edit|Write",
        "hooks": [{ "type": "command", "command": "f=$(jq -r '.tool_input.file_path') && npx prettier --write --ignore-unknown \"$f\"" }]
      }
    ]
  }
}
```

The command uses `jq` to read `.tool_input.file_path` into the variable `f`, then passes that path to `npx prettier --write --ignore-unknown`.